**Consulting checklist: confirming a client's tool can take Claude traces**

Use this checklist when a client building on the Claude API asks whether their observability tool can display OpenTelemetry traces, the per-request records made of spans for model requests and tool uses.

**Step 1: ask about the protocol.** The one requirement is that the tool accepts the OpenTelemetry Protocol (OTLP). Anthropic's partner list illustrates platforms that do. It does not limit which platforms may be used.

**Step 2: see whether the tool is a named partner.** These are some of the partners:

| Client says they use | Partner description |
| --- | --- |
| Honeycomb | Observability platform for the new shape of software |
| New Relic | Intelligent observability platform |
| Dynatrace | Observability built for the age of AI |
| Grafana Cloud | Fully managed open observability platform |
| Pydantic Logfire | Production-grade AI and general observability |
| Braintrust | Active observability platform for agents |
| LangSmith | Agent engineering platform |
| PostHog | All-in-one platform for building successful products |

A tool missing from this table may be one of the other partners, or it may be a non-partner that passes step 1.

**Step 3: select the partner as Provider.** In Full content mode, a span holds up to 0.75 MB of content by default. When a partner platform is chosen as the **Provider**, the Claude Console sets a limit that the platform accepts.

**Step 4: choose the tracing side.** SDK tracing covers clients that use the Anthropic SDK. API tracing covers any client, including the OpenAI SDK, and needs Admin permission.